**`result: approve(event) ? "allow" : "deny"` explained (Ruby, Claude Managed Agents beta)**

This expression fills the `result` field of a `user.tool_confirmation`, the event that answers a paused tool call. `approve` is a method you supply yourself, either prompting a person or applying a rule of your choosing. An unattended run should produce `"deny"`, and an `approve` that allows every paused call is never acceptable.

```ruby
def approve(event)
  print "Allow #{event.name}? (y/n) "
  $stdin.gets&.strip == "y"
end

{type: "user.tool_confirmation", tool_use_id: event.id,
 result: approve(event) ? "allow" : "deny"}
```